# Quick reference card: four Voyage AI methods and their inputs

Voyage AI by MongoDB splits its models into families, and the family determines which method to call. This card is organized by method.

**`embed()`** serves the text embedding models, such as `voyage-4`. In the `voyageai` Python package (version 0.3.7 or later for a MongoDB Atlas model API key):

```python
import voyageai

vo = voyageai.Client()  # uses VOYAGE_API_KEY
result = vo.embed(
    ["Sample text 1", "Sample text 2"],
    model="voyage-4",
    input_type="document",
)
```

Context length: 32,000 tokens, apart from `voyage-law-2` at 16,000.

**`multimodal_embed()`** replaces `embed()` for two models. `voyage-multimodal-3.5` turns interleaved text, images, and videos into vectors, which makes it the one to use for video. The earlier `voyage-multimodal-3` covers text interleaved with content-rich images: screenshots of PDFs, slides, tables, figures, and more. Context length: 32,000 tokens for either model.

**`contextualized_embed()`** replaces `embed()` for `voyage-context-4` and its predecessor `voyage-context-3`. Their output is one vector per chunk that reflects the whole document's context, with no manual metadata augmentation. `voyage-context-4` is optimized for general-purpose and multilingual retrieval quality. The limit is conditional: 120,000 tokens with `enable_auto_chunking` set to `true`, and otherwise 32,000 tokens summed over every input.

**`rerank()`** serves `rerank-3`, `rerank-3-lite`, `rerank-2.5`, and `rerank-2.5-lite`, which rank documents by relevance to a query. Context length: 32,000 tokens for each.